Over-specific instruction is prompt text that a developer added to make up for an older Claude model. Four forms are common: "verify twice," "be maximally thorough," a mandatory step-by-step procedure, and a hand-rolled reasoning scratchpad. After an upgrade, such as from Claude Opus 4.8 to Claude Opus 5, the newer model follows these instructions to the letter. The result is additional tool rounds and additional writing, billed to the developer, with accuracy no better than before.